Uneven performance or inconsistent reliability is something to allow for when a Claude feature has received less polish than Anthropic's generally available features get. Two groups of features fit that description: those labeled research preview, which are earlier in development, and those labeled beta, which are further along. Anyone using either kind should expect that how well it runs may vary.